A treasury analyst has just installed the TRES Finance plugin for Claude Code. Her batch of transactions was refused by TRES, and she wonders how to word her request so that the part of the plugin dealing with column names comes into play.

That part is the tres-upload-tx-header-validation skill, which holds the exact header names for the TRES Finance bulk transaction CSV upload. Its description lists trigger phrases, meaning the kinds of wording it is meant to respond to. They include:

- "fix my CSV headers"
- "bulk transaction upload failed"
- "missing required columns"
- "validate TRES upload CSV"
- "transaction CSV template headers"

After a refused batch, "bulk transaction upload failed" or "missing required columns" describes her case directly. Someone preparing a new file from nothing would be closer to "transaction CSV template headers".